# Line by line: the command that stages a Docker Compose release of self-hosted Claude Managed Agents

Preparing a Docker Compose upgrade centers on one chained command. It runs from the old stack's Compose directory (the one holding its `docker-compose.yml`) while the old stack is still running.

```bash
releases="<directory>"
tar -xzf "$releases/<archive>.tar.gz" -C "$releases" &&
sh "$releases/<archive>/compose/keep-names.sh" && cp .env compose.config.yaml "$releases/<archive>/compose/"
```

**Before the first line.** If your umask is stricter than `022`, run `umask 022` now. A new stack prepared under a stricter umask doesn't start.

**`releases="<directory>"`** takes the full path of the directory that holds the new archive. Choose a permanent one, because the new stack runs from there.

**`tar -xzf ...`** extracts the archive into that directory. Replace `<archive>` with the archive's file name minus `.tar.gz`.

**`sh .../compose/keep-names.sh`** runs a script shipped in the new archive. It writes your database and volume names into `.env`, which is how the new stack finds your existing data.

**`cp .env compose.config.yaml ...`** copies both settings files to the new Compose directory. It comes after the script, so the copied `.env` contains the recorded names.

When any of these commands fails, resolve the error before you edit the new files.

**After the command.** Two kinds of file remain:

- Files that you added to the old Compose directory are copied across. In Compose files that you wrote, check that relative paths still work.
- Other files that came from the old archive and that you edited are not copied. Repeat the edits in the new versions, since the old copies would discard the new release's changes.